**Handing an agent a second repository**

A dependency-upgrade bot is working in a session when its user mentions that a shared library, kept in another GitHub repository, needs the same change. The TypeScript developer reaches for `create` on the session's resources, as he would for agents or sessions, and finds no such method.

In Claude Managed Agents (beta), the method is named `add`: `client.beta.sessions.resources.add`, identical in Python and TypeScript. It calls AddResource:

```http
POST /v1/sessions/{session_id}/resources
anthropic-beta: managed-agents-2026-04-01
```

A resource is something attached to a session, and this endpoint attaches two types, `file` and `github_repository`. The library fits the second. Two limits apply. A `memory_store` resource cannot be attached this way, since it attaches only when the session is created. Self-hosted environments reject both `file` and `github_repository`. Raw requests also need `anthropic-version` and an API key.